**Who is responsible for the "loop" part of a Claude agent?**

*Beginner question, sorry! People keep saying an agent needs a loop that keeps it working on a task. Do I code that, or does it come built in?*

That piece is called the agent loop, and who supplies it depends on which of the three Claude build paths you use.

| Build path | Agent loop |
|---|---|
| Messages API | You write it |
| Claude Agent SDK | The SDK provides it, in a process you operate |
| Claude Managed Agents | Anthropic hosts it |

So you code the loop yourself only on the Messages API, which is also the path with the most control. The Agent SDK gives you the loop but leaves you operating the process. With Managed Agents, Anthropic hosts the loop along with tool execution and the runtime.